When the user name for a jump host, a host on the way to the target machine, is written in `ProxyJump`, Claude Desktop on macOS or Linux may be unable to pass it to the OpenSSH client. Edit `~/.ssh/config` for that user: take the name off `ProxyJump`, and set it with `User` inside the `Host` block that belongs to the jump host. The details for this case end with `the name is the jump host's`, on the card "This computer's ssh refuses the jump host's user name".